Growth % plus EBITDA margin % gives the Rule of 40, one of the metrics captured in a data pack for a software or technology business. Alongside it sit the magic number (sales efficiency), net revenue retention, churn on a gross and net basis, Customer Acquisition Cost (CAC), Lifetime Value (LTV), customer count by cohort, MRR and Annual Recurring Revenue (ARR). Rates appear as percentages, customer counts carry no $ sign, and ARR is currency. This is the Technology/SaaS adaptation of the datapack-builder skill in Anthropic's investment-banking plugin (financial-services GitHub repository).